**Q: What's actually inside the MCP Apps skill? I like to know what my agent is working from before I let it generate a project.**

The skill, `create-mcp-app`, contains three kinds of material: architecture guidance, best practices, and working examples. An AI coding agent with Skills support draws on them to generate your MCP App project, meaning an interactive UI application for the Model Context Protocol.

A skill is a folder of instructions and resources, so you can look through this one yourself. Clone the repository that holds it:

```bash
git clone https://github.com/modelcontextprotocol/ext-apps.git
```

The skill's folder is `ext-apps/plugins/mcp-apps/skills/create-mcp-app`.